**Meeting Automation (Zoom plugin use-case guide)**

Meeting Automation is a use-case guide inside the Zoom plugin, a partner-built Claude plugin for planning, building and debugging Zoom integrations. The plugin lives in Anthropic's knowledge-work-plugins repository on GitHub, and the guide is the file `partner-built/zoom-plugin/skills/general/use-cases/meeting-automation.md`. Its subject is the Zoom REST API as a tool for managing meetings programmatically: creating meetings, updating their settings, managing participants and deleting meetings, all without manual intervention.